Priya, a school bursar, works on a Windows desktop in the office and a Mac laptop at home. She has just installed Claude's add-in for her spreadsheets and wants to bring it up from the keyboard on either machine.

Claude for Excel, the sidebar that lets Claude read and work with a workbook, opens with a keyboard shortcut that differs by platform:

- On Mac, press Ctrl+Option+C.
- On Windows, press Ctrl+Alt+C.

The two shortcuts share the Ctrl and C keys. Only the middle key changes, Option on the Mac and Alt on Windows. Once the sidebar is open, Priya can type a plain-language request about her fee spreadsheet. Claude for Excel is available on all paid plans and is installed from the Claude for Microsoft 365 listing on Microsoft AppSource.